# Which tool does which job on Claude Platform on AWS

Administration of Claude Platform on AWS is split among the AWS Console, AWS IAM, and the Claude Console at `platform.claude.com`. Habits formed on a first-party Anthropic organization can send an administrator to the wrong place.

**API keys come from the AWS Console.** Requests authenticate either with AWS credentials or with keys generated there. The Claude Console does not issue keys for this platform, and keys from a first-party organization don't carry over. Neither do that organization's workspaces or Claude Console settings, so workspaces are created again and applications adopt the new authentication. The Anthropic SDK has a separate client class for the platform.

**Membership lives in AWS IAM.** People are managed there, not in the Claude Console. Access to the Claude Console is itself federated through IAM. A user assumes a role that holds `aws-external-anthropic:AssumeConsole`, picks **Admin** or **Developer** on the Claude Platform on AWS service page, and clicks **Sign in**. The AWS Console issues a JWT and redirects the browser to `platform.claude.com`. The first sign-in provisions the Claude Console user just-in-time.

**Charges run through AWS Marketplace.** Claude Consumption Units replace prepaid credits as the way usage is billed.

**Spend limits belong to the Claude Console.** Before setting one, confirm which organization the session is in. A session started from the AWS Console is scoped to the Claude Platform on AWS organization, and the bottom-left of the sidebar shows **Account managed by AWS**.